**Q: Machine-readable output from Claude Code plugin installs? I piped all of stdout into a JSON parser and it choked.**

`claude plugin install` has a `--json` flag intended for scripts. It replaces the human-readable message with one JSON object, which is printed on the last line of stdout. Parse only that line, because Claude Code prints any command that the marketplace declares ahead of it.

```bash
claude plugin install formatter@my-marketplace --json | tail -n 1
```

The object always has `command` (the subcommand that ran, such as `install`), `outcome` (`ok` or `failed`) and `message`. Other fields, such as `pluginId` or `scope`, show up only when they apply. A usage error like an invalid `--scope` prints no result line at all: it exits `1` with the reason on stderr.